**Check registry settings before upgrading to Claude Code 2.1.331 on Windows**

A broken value in registry-based managed settings can stop Claude Code's start on Windows. The changelog for 2.1.331, the release that changed start-up with such settings, therefore recommends reviewing them ahead of the upgrade. Precedence is the other reason it gives: the `managed-settings.json` file ranks below a registry policy under `HKLM`.